Luca, a support lead, opens Slack on Tuesday and finds that a thread about an escalated ticket ran to forty replies while he slept. He also realizes that he skipped the release channel for the whole of last week. Neither backlog is a daily habit, so he just needs to get current once.

Both situations suit a one-off recap from Claude Tag, meaning a summary that Claude returns a single time when asked. For the overnight thread, Luca asks about that thread alone:

```text
@Claude what got decided in this thread, and what's still open?
```

For the channel he neglected, he posts there:

```text
@Claude summarize what I missed last week, grouped by topic.
```

Each message works in any channel Claude is in. Claude reads the Slack history and posts the recap in the thread where Luca asked.